**Q: I want risk detection emails to link to our console. What exactly goes in `console.url` on self-hosted Managed Agents? Can I paste the full address from my browser?**

Trim it first. On a self-hosted Claude Managed Agents server, `console.url` takes an `https` address made of the scheme, host, and port, and nothing more. A value of the right shape looks like this:

```text
https://console.example.com:8443
```

Two server log messages cover the mistakes. An address that isn't `https` gives `console.url is not an https URL`, so switch to an `https` address. An address with a path after the host and port gives `console.url carries a path`, so delete the path. Restart the server once the value is corrected.